Deciding which groups receive which Claude Enterprise surfaces and connectors takes knowledge of everyday work and authority over data risk. Team leads or champions supply the first, since they know their teams' daily tasks and tooling. The second comes from people who can sign off on connector access. The Owner shows both groups the allocation of surfaces and connectors, the order of phases, and the workflow that lies behind every grant allowing a connector to write. Among the five rollout decisions, this one is called Access.